A market research firm has 250,000 open-ended survey answers to label by theme. The engineer plans to hand them all to Claude as one background job and wonders whether a pile that large can go in a single submission.

It cannot. Claude's Message Batches API, which processes Messages API requests asynchronously at 50% of standard prices, accepts up to 100,000 requests or 256 MB in one batch. With one request per survey answer, 250,000 answers need at least three batches, for example two of 100,000 and one of 50,000. The size cap matters as well: if each request carries a long prompt, a batch can reach 256 MB before it holds 100,000 requests and must be made smaller. In Python, each chunk gets its own `client.messages.batches.create(requests=[...])` call.